A retired couple both want Claude to make a scoreboard for their weekly games that sits on their phone screens. She has an iPhone, he has an older Android phone, and they don't know whether either device qualifies.

Claude's Home Screen widgets, which Anthropic announced on December 14, 2026, require iOS 26.4 or later, or Android 12 or later. Each of them should compare the version on their phone with those numbers. The feature launched in beta on Pro, Max, and Ultra plans.

If the phones qualify, getting started takes two steps: update the Claude app, then ask Claude to make a Home Screen widget. Anthropic's Help Center has articles with more information for iOS and for Android.